**Is the check on a chosen Claude API latency result just an ablation, or does it go the other way too?**

Both ways. After a measured latency search (many latency changes compared on an eval) picks a result, the check subtracts and adds.

Subtracting: each kept change is removed once. Adding: each change that was left out of the combinations (the sets of changes switched on together) is added once, and so is each change that hasn't yet been run against the eval, such as one only timed on a single request or sized from logs.

Run both directions in the same passes as the result being checked. A pass runs its configurations over the same tasks, interleaved, with your current setup among them.